Automatic tracking of expenses and income from incoming mail is the job of the Finance Email Tracker, a sample listener in the UI State and Components Specification of the email-agent demo (anthropics/claude-agent-sdk-demos). To respond when mail arrives, it declares `event: "email_received"`, and it is switched on with `enabled: true`. Its identifier is `id: "finance_email_tracker"`, accompanied by a human-readable `name` and a `description`. These five properties sit in the exported TypeScript `config` object, whose type is `ListenerConfig`.

```typescript
// three of the five properties in config
id: "finance_email_tracker",
enabled: true,
event: "email_received"
```